**How to set up Claude Cowork for selected teams**

These steps use the admin controls that Anthropic announced on April 9, 2026, the day Claude Cowork became generally available on all paid plans.

1. **Put users into groups.** Role-based access controls are a Claude Enterprise feature. An admin on that plan can build groups manually, or via SCIM from the organization's identity provider.

2. **Give each group a custom role.** The role defines which Claude capabilities the group's members can use. This is how an admin turns Claude Cowork on for specific teams, and the assignments can be adjusted as adoption grows.

3. **Set a budget for each team.** Group spend limits are per-team budgets set from the admin console. They can be changed as the admin learns what each team needs.

4. **Decide what each connector may do.** An MCP connector links Claude Cowork to a tool the team already uses. Per tool connector controls, also configured from the admin console, restrict which actions are available within each connector. One possible setting allows read access while disabling write operations. Unlike roles and budgets, which attach to groups, these permissions apply org-wide.

5. **Have people install the app.** Claude Cowork is reached through the Claude desktop app, downloaded at claude.com/download. As of the April 9, 2026 announcement, it was generally available on macOS and Windows, as was Claude Code on Desktop, on all paid plans.